The tool search pattern for Claude shrinks the context that a conversation starts with. According to the Claude Cookbook recipe "Tool search with embeddings" (November 24, 2025), an initial load of thousands of tokens, made up of 19+ tool definitions, drops to one definition, that of the `tool_search` tool through which Claude asks for other tools on demand. The recipe puts the resulting cut in context usage at 90%+ and lists this benefit under the heading of context optimization.